**What exactly do I ask our identity admin for so that my agent can get tokens? I don't know what she needs from me.**

Send her three things: agent IDs, the MCP server and the scope. With workload authorization grants (beta, self-hosted Claude Managed Agents), your server signs a short-lived JWT that identifies the agent and trades it for an OAuth access token at the authorization server that protects the MCP server. That authorization server has to allow the agent's ID, for that particular MCP server and that scope.

Include subagents in the list. Each subagent that calls the MCP server needs its own ID allowed as well, so the parent agent's ID alone isn't enough when subagents make the calls.